**Q: I'm a data scientist, not a biologist, but I've been handed a single-cell RNA-seq project. Is Claude's single-cell-rna-qc skill meant for someone like me?**

Yes. Data scientists who work with single-cell RNA-seq data are one of the four groups that the single-cell-rna-qc skill is designed for. The other three are bioinformaticians, computational biologists and single-cell genomics researchers. What these people share is the data type and the need: they want to assess data quality quickly, find and filter low-quality cells, and get standard quality control visualizations without writing the code from scratch. If that describes your project, the skill fits, and you can use it in Claude Code or in Claude.ai.